Permission errors during a Claude Code install call for different responses depending on how the install was done. If the native installer is the one failing, the directory it writes to may not be writable, and checking that directory's permissions is the next step. If Claude Code was installed earlier through npm and the errors are specific to npm, the fix is to leave npm and move to the native installer, which runs with:

```bash
curl -fsSL https://claude.ai/install.sh | bash
```